A platform engineer ran the numbers on a price cut using his team's traffic from half a year ago and found the savings modest. A colleague says the old traffic understates the benefit, and he wants to know if that is right.

Anthropic's reasoning supports the colleague. In its article on Claude Opus 5.5 and context-heavy sessions, Anthropic said that for customers billed by token, the Opus 5.5 price change saves more on current Claude Code traffic than it would have six months earlier. Context per request in Claude Code grew roughly 2.6x in that time, so more of the bill is now re-read context. Re-read context is the part that got the steepest cut: 60% off the price of reading a cached token, against 20% off input and output tokens. His estimate would be more accurate using recent traffic.